How long do users wait before the first word shows up? Amara, a site reliability engineer, was asked to chart that for an internal support bot, and she started by wrapping a stopwatch around the message loop.

The TypeScript Agent SDK already reports the figure. `SDKPartialAssistantMessage`, the streaming partial message with `type: "stream_event"`, has an optional `ttft_ms` field: the time to first token, in milliseconds. It is present only on `message_start` events, so code must expect it to be missing from every other stream event. These messages arrive only when `includePartialMessages` is true.

```typescript
import { query } from "@anthropic-ai/claude-agent-sdk";

for await (const message of query({
  prompt: "How do I reset my VPN token?",
  options: { includePartialMessages: true },
})) {
  if (message.type === "stream_event" && message.ttft_ms !== undefined) {
    console.log(`First token after ${message.ttft_ms} ms`);
  }
}
```